Code that decides whether more revision is coming has to wait until the grader completes its scoring of an iteration. In Claude Managed Agents (beta), that completion arrives as one event whose `result` drives what happens next for the outcome (the rubric-graded goal). Beside it are `explanation`, `usage`, `iteration`, `outcome_id` and `outcome_evaluation_start_id`. The event type is `span.outcome_evaluation_end`.

```python
# Python, with the event as a dict
if event["type"] == "span.outcome_evaluation_end":
    print(event["outcome_id"], event["iteration"], event["result"])
```